**Matching replies across Claude Code versions**

Reply-matching code in a TypeScript Agent SDK application may meet frames from an older Claude Code that doesn't send the full list of answered messages. The sign is a first reply or a result that identifies one answered message while `user_message_uuids` is missing. Check the list when it is present, and otherwise compare against the single echoed identifier, `user_message_uuid`.

```typescript
function matches(
  frame: { user_message_uuid?: string; user_message_uuids?: string[] },
  sentUuid: string,
) {
  return frame.user_message_uuids
    ? frame.user_message_uuids.includes(sentUuid)
    : frame.user_message_uuid === sentUuid;
}
```